**What fields make up a Zoom webhook subscription object? I've only ever seen a URL and a list of events.**

There is a third field, `secret_token`. The partner-built Zoom plugin in Anthropic's knowledge-work-plugins repository gives this schema for the subscription object in its webhook subscriptions reference:

```json
{
  "notification_endpoint_url": "string (HTTPS URL)",
  "events": ["array of event type strings"],
  "secret_token": "string (for signature verification)"
}
```

`notification_endpoint_url` is a string holding the HTTPS URL that receives notifications. `events` is an array of event type strings, for example `meeting.ended`. `secret_token` is a string used for signature verification. The URL and the events array are the two settings that the plugin marks as required for a subscription.